Adjustable settings, such as those controlling energy delivered to a participant, and correct sizing for each individual are the device counterparts of drug dosing. A trial of such a device should describe them where they apply, even though most of the surrounding guidance is written for drugs. The point is made at the end of Dosing and Administration, Section 6.1.2 of the FDA Clinical Protocol Template in Anthropic's anthropics/healthcare clinical-trial-protocol skill.